**Q: Won't Anthropic's encryption app need a pile of Microsoft Graph consents before Claude can use our Azure key?**

No. Anthropic's application for customer-managed encryption keys (CMEK), `anthropic-cmek-client-us`, requests no Microsoft Graph permissions at all. Its access to your Azure Key Vault key comes from one Azure role that you assign: **Key Vault Crypto Service Encryption User**.

That role allows two things. The application can read the key's metadata, and it can use the key to wrap and unwrap other keys. You assign the role on the individual key that Claude Platform or Claude Enterprise will use. If your approval ticket has a field for Graph permissions, the correct entry is none, and the role name above is the access being requested.